A 400 error reading "cursor does not match current query parameters" from the Claude Enterprise Spend Limits API points to a filter that changed during pagination. It occurs when a request alters `actor_ids[]`, `status[]`, `period[]` or `user_ids[]` but still sends a cursor issued under the earlier values. The fix is to drop that cursor and begin again at the first page. The cause is cursor binding: each `next_page` value is tied to the filters of the request that produced it.